**Validate, verify, then dispatch**

A Zoom meeting event such as `meeting.started` reaches its handler only after two earlier checks have run. The first looks for the `endpoint.url_validation` event and, on finding it, returns the challenge response immediately. The second verifies the request's signature and ends the request with HTTP 401 if it is wrong. Dispatch to an event handler is the third and last step. This order of URL validation, signature verification and event processing is the one used by the Express webhook endpoint in "Meeting Details with Event Subscription", a use case of the partner-built Zoom plugin in anthropics/knowledge-work-plugins.